**Q: Some of us type `opus`, others use dated IDs, and a few are on Amazon Bedrock. Do I have to list every spelling in my PreModelSwitch matcher?**

One name is enough. For PreModelSwitch hooks (Claude Code v2.1.251 or later), Claude Code compares the matcher against the canonical name of the model the session is switching to, and it ignores any `[1m]` suffix. An alias such as `opus`, a dated model ID and a provider-specific ID such as an Amazon Bedrock model ID each match the single canonical name they resolve to. The matcher `claude-opus-5` therefore covers every spelling of Opus 5.

One exception applies: when Claude Code can't determine a canonical name for the target, it runs every PreModelSwitch hook regardless of matcher.